Every December, a garden centre's operations lead rebuilds the phone menu that greets callers, changes how the sales line queues calls, and removes the menus left over from summer. He wants a script to make those changes in Zoom Phone.

According to the classic OAuth scopes reference in the Zoom plugin's oauth skill (`partner-built/zoom-plugin` in `anthropics/knowledge-work-plugins`), the permission that covers this work is the `phone:write:admin` scope. Its call-routing APIs include Add an auto receptionist, Update an auto receptionist and Update auto receptionist IVR, where IVR is the interactive voice menu. The delete API is named Delete a non-primary auto receptionist, so it applies to the non-primary ones. For queues, the scope lists Update call queue details and Delete a call queue. It also lists Add a group call pickup object and Delete group call pickup objects.